To keep HubSpot from rejecting a social post whose date has gone by, every `scheduledAt` value is checked against the current UTC time before `POST /social/posts` is called. When the comparison turns up a past date, Claude tells the owner and asks which of two options to take: skip the post or reschedule it. For a lapsed April 30th post, for instance, the suggested alternative to skipping is moving it to next week. This pre-staging check is an instruction in canva-creator, a skill of Anthropic's Small Business plugin in the anthropics/knowledge-work-plugins repository.